Backend developer Yuki pulls the bearer value out of an incoming request, hands it straight to her JWT library, and can't get it to verify. The request came from a Claude Code session in her company's self-hosted environment (public beta on Team and Enterprise plans).

The value of `CLAUDE_CODE_SESSION_ACCESS_TOKEN` isn't a bare JWT. A prefix comes before the standard three parts:

```text
sk-ant-cc-<base64url header>.<base64url payload>.<base64url signature>
```

Yuki needs to strip `sk-ant-cc-` before passing the remainder, a standard compact JWT, to the library. She should also reject any value lacking that prefix, because tokens for Anthropic-hosted cloud sessions begin with `sk-ant-si-` and are signed by a different key set. In Python:

```python
PREFIX = "sk-ant-cc-"

if not raw.startswith(PREFIX):
    raise ValueError("not a self-hosted runner session token")
token = raw.removeprefix(PREFIX)
```